**Q: Full tool list for Descrybe Legal Engine?**

The Descrybe Legal Engine listing in the Claude marketplace names 13 tools. They come through the Descrybe Connector, which gives Claude access to legal research tools for working with U.S. primary law. In the listing's order, they are:

- `analyze_legal_question`
- `search_cases_by_concept`
- `search_case_text`
- `find_case_from_reference`
- `extract_case_references`
- `get_case_details`
- `get_case_pdf`
- `get_case_passages`
- `get_case_summary`
- `search_laws_and_rules`
- `check_case_status`
- `find_cases_that_cite`
- `verify_quote`

The listing's description says the connector can analyze a research question, search cases, statutes and regulations, retrieve case material, check treatment status, find citing cases and verify quoted language.